`PROJECT_NAME` is the setting that names which project the agent builds in the archived riv2025-long-horizon-coding-agent-demo. It is defined in the Makefile with the default value `canopy` and travels as an environment variable through Bedrock AgentCore to the container. There, the orchestrator `bedrock_entrypoint.py` reads it:

```python
os.environ.get("PROJECT_NAME", "canopy")
```

The orchestrator then passes the value on to the session manager `claude_code.py` as the argument `--project {project_name}`.